Verification through a program such as Anthropic's Cyber Verification Program was the entry condition for one model released on November 9, 2026. Verified organizations paid $40 USD per million output tokens and $8 USD per million input tokens for a model aimed at long-horizon agentic work and demanding reasoning. They also had to accept 30-day data retention, because use under zero data retention was possible only if Anthropic expressly authorized it. That model was Claude Mythos 5.2 (`claude-mythos-5-2`).